**Why an MCP server doesn't show up when browsing in Claude**

If people can't find an MCP server by browsing or searching inside Claude, check whether it has a listing in Anthropic's directory. Publishing to the open MCP Registry or any other outside list has no effect on discovery in Claude. A server that users add by URL carries a custom label and is absent from browse, search and the in-chat recommendations called Suggested Connectors. Those three discovery paths, along with a named card and logo, belong to directory connectors.